**Q: What goes inside the manifest of an ASM JSON file?**

In the Allotrope Simple Model (ASM) structure shown in the schema overview of the instrument-data-to-allotrope skill, from Anthropic's bio-research plugin, the manifest sits under the key `$asm.manifest`. The manifest is the part of an ASM document that links to ontologies and schemas. The example gives it two lists, `vocabulary` and `contexts`:

```json
"$asm.manifest": {
  "vocabulary": ["http://purl.allotrope.org/voc/afo/REC/2023/09/"],
  "contexts": ["http://purl.allotrope.org/json-ld/afo-context-REC-2023-09.jsonld"]
}
```

Both values are arrays of URLs. In this example `vocabulary` holds one entry under `purl.allotrope.org/voc/afo`, and `contexts` holds one `.jsonld` file.